**Q: What has to be true before revoking a CA on a Claude Enterprise MCP tunnel? One of our installs is idle, so can I ignore it?**

Two conditions must hold. No certificate authority (CA) replacement may be under way, though a replacement that stopped at the limit of two CAs doesn't count as under way. And each install must pass a tool call test on the CA that is staying.

Your idle install can skip the test if it serves no requests, and so can an install whose CA is revoked or expired. Don't drop it from your inventory, though: its CA remains on the list of CAs in use. Research preview tunnels in claude.ai follow these rules only on release 3.0.0 or later.